A bare address such as `example.com` can reach a custom browser driver with no scheme, because the beta browser toolset in Anthropic's Python and TypeScript SDKs passes along a policy-approved URL in the form Claude wrote it. The history keywords `"back"` and `"forward"`, and the keyword `"reload"`, arrive through the same field. Anthropic's sample URL policy, the function that checks navigation targets, and its sample automation backend both prepend `https://` to schemeless URLs. The field is `input.url` on the `navigate` method's input.

```typescript
const page = await this.backend.goto(input.url, input.tab_id);
```